# FAQ: streaming from the Ruby tool runner

The Claude Ruby SDK includes a tool runner, in beta on every model, which runs your tools when Claude requests them and tracks the conversation for you.

**Do I pass a stream option to `tool_runner`?**

No. Create the runner with `model:`, `max_tokens:`, `tools:` and `messages:`, then call `each_streaming` on it. A parameter is how Python (`stream=True`) and TypeScript (`stream: true`) enable streaming. Ruby uses a method, as do C# with `runner.Streaming()` and Java with `runner.streaming()`. Go takes a third route: the `NewToolRunnerStreaming` constructor, iterated through `runner.AllStreaming(ctx)`.

**What does a complete loop look like?**

Here `CalculateSum` is a tool class defined elsewhere in the program.

```ruby
client = Anthropic::Client.new
runner = client.beta.messages.tool_runner(
  model: Anthropic::Model::CLAUDE_OPUS_5_6,
  max_tokens: 1024,
  tools: [CalculateSum.new],
  messages: [{role: "user", content: "What is 15 + 27?"}]
)

runner.each_streaming do |stream|
  stream.each do |event|
    case event
    when Anthropic::Streaming::TextEvent
      print event.text
    when Anthropic::Streaming::InputJsonEvent
      print event.partial_json
    end
  end
  puts
end
```

**Why does the block receive `stream` and not `event`?**

Each iteration of a streaming runner yields a stream object for a turn. The events are one level down, which is why `stream.each` is nested inside.

**Which attribute do I read?**

It depends on the event class. Use `text` on an `Anthropic::Streaming::TextEvent` and `partial_json` on an `Anthropic::Streaming::InputJsonEvent`.

**We also have a PHP application. Can it copy this pattern?**

It cannot for now. The PHP SDK has a tool runner, created with `$client->beta->messages->toolRunner(...)`, but streaming is not currently available with it.